An operations dashboard at an online marketplace kept reporting zero banned user profiles, although the developer, Lena, had seen some in the organization. Her loop asked the Claude API for banned profiles and stopped as soon as a response came back with an empty list.

The stopping rule was the bug. On the List User Profiles endpoint, `GET /v1/user_profiles`, the `enforcement_status[]` query parameter filters profiles by status. With it set, a page may hold fewer profiles than `limit` (the maximum per page), or none at all, and still carry a `next_page` cursor. This happens because the service examines a bounded number of profiles per request.

Neither an empty `data` array nor a short one marks the end. Lena's loop should pass each `next_page` value back as `page` and stop only when `next_page` is null, the one sign that the listing is complete.